A flight school's study assistant has a weather lookup tool that runs in the school's own backend. During a long briefing the response pauses at its length limit, and the finished part already contains a complete call to that tool. The backend's reflex is to run the lookup and attach the answer right away.

Under Resumable Messages, a Claude API beta (header `resumption-2026-10-08`) that continues a paused turn with a resumption token, the resuming request should not include that answer. While `stop_details.resumption` has the type `available`, the backend adds the response's `content`, including the complete `tool_use` block, to the `assistant` message at the end of `messages`, with no `tool_result`. It sets `resumption.token` to the response's token and sends the request again. A stop at `tool_use` is different: it has no `resumption` field at all, so the resume loop ends there.